Append-only forms let a Claude conversation change without editing what was already sent. They matter under preserved thinking, where a replayed thinking block is checked against the conversation that came before it. Certain changes have no such form unless a newer beta supplies one, and two betas do: on-demand compaction (`compact-2026-09-04`) and defining a tool inside a message (`inline-tools-2026-09-15`). Where the relevant beta is not available, those changes are handled in one of two ways: measure and decide, or freeze and replay.